**The low-level `Server` class and Claude file uploads**

The low-level `Server` class, in both the TypeScript and Python MCP SDKs, is the class to use when a remote MCP server that works as a Claude connector needs to receive uploads. An upload is a user's file that Claude sends to a tool. Uploads run on File Uploads and Downloads (`io.modelcontextprotocol/files`), an experimental MCP extension in which breaking changes are expected.

TypeScript:

```ts
import { Server } from "@modelcontextprotocol/server";
```

Python:

```python
from mcp.server.lowlevel import Server
```